A local history teacher preparing a unit on Lake Tahoe wants to explain to students how long an abandoned hazard had sat in the lake and why it was so tangled to deal with. Anthropic's case study on the Tahoe Lead Removal Project gives the timeline. The six miles of decommissioned lead telecommunications cables were originally laid in 1955. They had been unused since the 1980s. When residents discovered them, they faced a complex environmental and regulatory puzzle, and a lawsuit filed in 2021 compounded it. For the classroom, that yields three dates to anchor the story: installation in 1955, disuse from the 1980s, and litigation beginning in 2021, all before the community group used Claude to build its case for removal.